Last spring, Priya tried out a small relay program on her laptop and later deleted it. Now every prompt in Claude Code fails with `Connection refused`, yet `curl -I https://api.anthropic.com` reaches the API without trouble.

The likely culprit is a leftover `ANTHROPIC_BASE_URL`. When that environment variable is set, Claude Code sends model requests to its address instead of `api.anthropic.com`. If it points at a local proxy or gateway that is no longer running, the connection is refused even though `curl` works. She can print the value:

```bash
echo $ANTHROPIC_BASE_URL
```

In PowerShell, the command is:

```powershell
echo $env:ANTHROPIC_BASE_URL
```

Priya should also look in the `env` block of her Claude Code settings files. Once she finds the stale value, she removes it from her shell profile or settings and starts Claude Code from a new terminal.